**How action buttons reach the chat interface in the email-agent demo**

Before a user can click anything, the frontend has to learn which actions the agent has prepared. The email-agent demo in `claude-agent-sdk-demos` handles this with a WebSocket message from the server, as laid out in its Actions Specification (v2). The payload has an `actions` field typed `ActionInstance[]` (the agent's ready-to-run operations) and a string `sessionId`, and the client turns the listed instances into interactive buttons. Its full TypeScript shape is `{ type: "action_instances", actions: ActionInstance[], sessionId: string }`, so the message type to handle is `action_instances`.